**`BadRequestError` and `UnprocessableEntityError`**

`BadRequestError` corresponds to HTTP 400 from the Claude API and `UnprocessableEntityError` to HTTP 422. Those spellings apply to the Anthropic Python, TypeScript and Ruby SDKs. The remaining SDKs rename both classes in a regular way:

| SDK | 400 | 422 |
|---|---|---|
| Java, PHP | `BadRequestException` | `UnprocessableEntityException` |
| C# | `AnthropicBadRequestException` | `AnthropicUnprocessableEntityException` |

Both statuses fall in the non-retryable 4xx category.